The Migration Tips in the plugin-dev toolkit's hook migration guide (anthropics/claude-plugins-official) end with three recommendations for Claude Code plugin authors who replace script-based command hooks with LLM-evaluated prompt hooks. "Look for improvements" means using the migration as an opportunity to enhance validation. "Keep scripts for reference" means archiving old scripts in case their logic has to be consulted. "Document reasoning" means explaining in the README why the prompt hook is better.